Either of two roles, Primary Owner or Owner, is enough to set up an organization-held encryption key on Claude Enterprise. That key may sit in Google Cloud KMS, Azure Key Vault, or AWS KMS, since Claude Enterprise works with all three. Anthropic then uses it to encrypt certain data that Claude stores at rest. The feature being configured is customer-managed encryption keys (CMEK).